**Spot the bug: four repairs for Anthropic TypeScript SDK code**

Each fragment uses `@anthropic-ai/sdk` to call the Claude API, with `const client = new Anthropic()` already in place. Find the flaw before reading the repair.

**1. Reply treated as a string**

```typescript
const message = await client.messages.create({
  max_tokens: 1024,
  messages: [{ role: "user", content: "Name a river" }],
  model: "claude-opus-5-6"
});
const reply: string = message.content;
```

*Repair:* `content` is a collection of content blocks. Walk it with `for (const block of message.content)` and use `block.text` once `block.type === "text"` holds.

**2. Tokens guessed from character counts**

A teammate divides the reply's length by a constant to log consumption.

*Repair:* the response reports exact usage. `console.log(message.usage)` prints an object such as `{ input_tokens: 25, output_tokens: 13 }`.

**3. A missing `await` on a raw stream**

```typescript
const stream = client.messages.create({
  max_tokens: 1024,
  messages: [{ role: "user", content: "Name a river" }],
  model: "claude-opus-5-6",
  stream: true
});
for await (const messageStreamEvent of stream) {
  console.log(messageStreamEvent.type);
}
```

*Repair:* write `const stream = await client.messages.create(...)`. The pattern without a leading `await` belongs to the helper, `client.messages.stream({...}).on("text", ...)`, where the wait comes later, at `await stream.finalMessage()`, which yields the accumulated message.

**4. A loop that cannot be stopped**

After fixing fragment 3, the author sets a `done` flag when the user presses Stop, then skips the remaining events with `continue`.

*Repair:* skipping events cancels nothing. Leave the `for await` loop with `break`, or call `stream.controller.abort()`. Either one cancels the stream.